# What the Get Activity Summaries endpoint reports

Organizations on a Claude Enterprise plan can read a day-by-day picture of their own usage through Get Activity Summaries, a beta analytics endpoint of the Claude API at `GET /v1/organizations/analytics/summaries`. The calling API key needs the `read:analytics` scope. The figures are organization-wide and cover a date range that the caller chooses.

The response's `data` array holds one `BetaAnalyticsSingleDayActivitySummary` object per day, oldest first. The series begins on `starting_date`, which is included, and stops before `ending_date`, which is excluded.

Each daily object carries `starting_at` and `ending_at` timestamps and several groups of numbers:

- **Seats and invites:** `assigned_seat_count` and `pending_invite_count`.
- **Overall activity:** `daily_active_user_count`, `weekly_active_user_count` and `monthly_active_user_count`.
- **Adoption:** `daily_adoption_rate`, `weekly_adoption_rate` and `monthly_adoption_rate`.
- **Prefixed activity counts:** the daily, weekly and monthly active user counts appear again under the prefixes `chat_`, `cowork_`, `chat_cowork_unified_`, `claude_code_`, `claude_design_`, `claude_tag_`, `office_agent_` and `science_`. One such field is `claude_code_weekly_active_user_count`. The separate field `science_entitled_user_count` is also present.

Recent numbers are provisional. Data typically becomes available with a 1-day lag, although the lag varies by query, and a day's values may be revised by a few percent over the days that follow. A count read on the first day it appears can therefore differ slightly from the count for the same day read later. When a request names a date that is too recent, the error states the latest available day.